**How to attach price references to a Bedrock proof of concept**

Suppose a TypeScript prototype calls Claude Opus 4.6 through Amazon Bedrock's `bedrock-runtime` endpoint, the one that offers the `InvokeModel` and `Converse` APIs, and a manager asks where the cost figures come from.

1. Record exactly what the prototype calls. This one uses the `us.` regional prefix and sends the request to `us-west-2`, a region that the prefix covers:

```typescript
import AnthropicBedrock from "@anthropic-ai/bedrock-sdk";

const client = new AnthropicBedrock({
  awsRegion: "us-west-2"
});

const message = await client.messages.create({
  model: "us.anthropic.claude-opus-4-6-v1",
  max_tokens: 256,
  messages: [{ role: "user", content: "Hello, world" }]
});
```

   Install the SDK with `npm install @anthropic-ai/bedrock-sdk@0` and pin it. The latest SDK version sends API version `2026-10-21` by default. Models numbered 4.6 or lower don't support that version on Bedrock, and such requests can return a 400 error.

2. Open AWS's Amazon Bedrock pricing page at https://aws.amazon.com/bedrock/pricing/ to check what Claude costs on this endpoint.

3. Add AWS's pricing documentation, the Bedrock pricing guide. It belongs to the AWS Bedrock user guide and sits at https://docs.aws.amazon.com/bedrock/latest/userguide/bedrock-pricing.html.

4. Finish with Anthropic's side. Its pricing details for Claude through Bedrock are under "Cloud platform pricing" in the Claude Platform documentation.

5. Count the entries before sending the note. A complete list has three pricing references: AWS wrote two of them, the pricing page and the pricing guide, and Anthropic wrote the third.